**Q: I'm new to Zoom development. I figured the Meeting SDK and the Video SDK are interchangeable enough that I can skip checking which one my Windows app uses. Can I?**

No. In the partner-built Zoom plugin (anthropics/knowledge-work-plugins), the Video SDK Windows preflight runbook makes this its very first check, called confirming the integration surface. You confirm that the app is a Video SDK custom session flow for Windows and not the Meeting SDK. You also verify that the UI and state are driven by session events, not by meeting semantics. If the app runs on a wrapper platform, the runbook adds a further requirement: checks that the JS/native bridge stays synchronized.